**What a row with no project ID holds**

A row with no project ID, in a Usage and Cost Analytics API report grouped by project and project tag (beta), collects usage and cost from several origins. These include:

* Usage outside a project, even if its chat or session has a tag.
* Usage from products that don't record a project.
* Most usage from before reporting by project was available to the organization.
* Some usage that had no project assigned when it occurred, though its session has a project.